The result type `succeeded` in Claude Message Batches (asynchronous processing of many Messages API requests) does not prove that a request was answered. A request declined by a safety classifier also carries this type, and what marks it is the stop reason `refusal` on its message. Code that looks only at the type will count refusals as ordinary results. In Python, test both fields on a batch result:

```python
result.type == "succeeded" and result.message.stop_reason == "refusal"
```